A student writing up notes for a web development course wants an exact inventory of what an add-on for Adobe's React component library exposes, tool by tool, so the notes don't get the names wrong. The React Spectrum (S2) plugin in the Claude marketplace offers six tools:

- `list_s2_pages`
- `get_s2_page_info`
- `get_s2_page`
- `search_s2_icons`
- `search_s2_illustrations`
- `get_style_macro_property_values`

They line up with the plugin's description. The first three concern documentation pages, which the plugin can list and read. The two search tools cover the available icons and illustrations. The last one matches the lookup of available styling token values. All six serve one purpose: browsing the React Spectrum (S2) documentation while building apps with Adobe's React Spectrum component library.